**What do I need installed before I can contribute to Claude Code Base Action?**

The contributing guide for Claude Code Base Action, the file `base-action/CONTRIBUTING.md` in the anthropics/claude-code-action GitHub repository, names four prerequisites. You need the Bun runtime. You need Docker, which is there for running GitHub Actions locally. You need `act`, the tool from nektos/act, although the project's test script installs it automatically. The fourth is an Anthropic API key, which is used for testing. Claude Code Base Action itself is the GitHub Action that lets you run Claude Code inside your own GitHub Actions workflows.